**Two packages both called `mcp`? Which do I import for Claude in Go?**

*Total beginner with MCP servers. Every snippet mentions `mcp.` and `mcpsdk.` and I'm lost.*

Import both, and alias one so the names don't collide:

```go
import (
    "github.com/anthropics/anthropic-sdk-go/v2/mcp"
    mcpsdk "github.com/modelcontextprotocol/go-sdk/mcp"
)
```

The first is part of Anthropic's Go SDK and turns an MCP server's tools into tools for the beta tool runner, through `mcp.NewBetaTool`. Fetch it before you use it:

```
go get github.com/anthropics/anthropic-sdk-go/v2/mcp
```

The second, aliased `mcpsdk`, provides the MCP client side: `mcpsdk.NewClient`, `mcpsdk.Implementation` and `mcpsdk.CommandTransport`, which you use to open the session with the server. One package connects to the server, and the other adapts its tools for Claude's runner.